Beautiful.ai MCP, the Claude marketplace connector for building and editing presentations, has five listing tools whose names begin with `list_`:

```
list_icons
list_shared_knowledge_notes
list_shared_themes
list_slide_templates
list_themes
```

Two of the five, `list_shared_themes` and `list_themes`, refer to themes in their names. The connector belongs to the Beautiful.ai plugin.